**Q: Vapi MCP simulation tools: names?**

Vapi MCP is the Claude marketplace connector for Vapi voice AI agents, and simulations are how it lets Claude test an agent before it goes live. Its simulation tools include these, grouped by prefix.

Create:
- `create_simulation`
- `create_simulation_personality`
- `create_simulation_scenario`
- `create_simulation_suite`

Get:
- `get_simulation_run`
- `get_simulation_run_item`

List:
- `list_simulations`
- `list_simulation_personalities`
- `list_simulation_runs`
- `list_simulation_scenarios`
- `list_simulation_suites`

The names refer to simulations, personalities, scenarios, suites, runs and run items. The connector's listing describes the overall workflow as creating simulations, running them against your agent and reviewing the results.